Paying for a response does not make it usable. With structured outputs on Claude Opus 5.6 and Claude Sonnet 5.6, a request can be billed and return HTTP 200 even though the output never conformed to the supplied JSON schema. Such a response may have no `content` at all or only truncated JSON, and tool calls inside it must be left unexecuted. Client code should drop it entirely. The Claude API labels this case with `stop_reason: "schema_enforcement_failed"`.